The `usage` object appears in API responses from Claude in Microsoft Foundry, because those responses follow the standard Claude API response format. What is specific to Foundry sits in the HTTP response headers, which carry request identifiers for debugging and tracing. One example is `apim-request-id`, the Azure API Management identifier.